An engineer at a wind farm operator asks a chat assistant for a turbulence forecast, which takes six minutes to compute. Claude answers that the forecast is still running, and the numbers never show up. The developer's loop treats any response without a tool call as the finish line and exits.

The app uses async tools on the Claude API: it answers a slow custom tool call with a running result (`"status": "running"`) and sends the real output later as a late result. Claude can end its turn in between. That response has a `stop_reason` of `end_turn` and no tool call, but the forecast isn't done, and a loop that stops there never sends the call's result.

The exit condition needs a second test. Keep looping until no async call is running: wait for a running call to have a result, then send it in a `user` message.